Vanta, a trust management platform, uses Claude through the Claude Platform to automate compliance remediation instructions, meaning the directions that tell a customer how to fix a security issue. Vanta's Claude customer case study says the result is precise, code-based solutions that help customers fix problems quickly. Before this, arriving at those fixes required manual research and implementation.